# Questions and answers: measuring new models with Claude Academy's course for scientists

**A new model has strong public scores. Will it be better at my research?**
Those scores reveal little about your own work. Claude Academy's course "AI Fluency for Scientists (beta)" advises building a small benchmark of your own, which gives you a repeatable way to see whether AI is improving at the tasks that matter to you.

**How long does it take to judge a new model once I have one?**
Minutes.

**How do I run the benchmark?**
You ask Claude to save it as a skill, and afterward you type "run my benchmark" in any chat. Claude answers all five items and grades each answer. The output is a table that marks every item as pass or fail and gives the reason.

**Is the benchmark the only thing that the course has me build?**
No. The five-task benchmark is one of three. You also set up a workspace where Claude already knows your research, so that you stop explaining it, and an agent that finds new papers in your field and sends you a report every week.

**How much time does the whole course need?**
Plan for roughly 3 hours across 40 lessons. Each runs from 2 to 7 minutes, and the majority are exercises that you do yourself in Claude.

**Do I receive a badge for finishing?**
No, this course has no completion badge.